**Q: Surely removing an MCP tunnel works identically everywhere? I wrote a runbook for Claude Platform and planned to reuse it for a client on Claude Enterprise.**

Don't assume it carries over. Claude Enterprise has its own steps for three tasks: tracking expiry dates, responding to a compromised MCP tunnel, and removing an MCP tunnel. Your runbook describes MCP tunnels on Claude Platform, a research preview, where removal means stopping the stack, archiving the tunnel in the Claude Console and deleting the stored credentials.

For the client, build the removal, breach response and expiry tracking procedures from the Claude Enterprise guidance for MCP tunnels.